**The `isn't installed here` line in `/plugin`**

`isn't installed here` is the ending of a line that Claude Code shows on the **Errors** tab of the `/plugin` panel. It appears for a plugin that only the project's `.claude/settings.json` enables and that you haven't installed, provided the plugin's marketplace was already on your machine when the session started. The line reflects a default rule: an `enabledPlugins` entry in project settings alone doesn't make a plugin load at session start. You need to install the plugin on your own machine first.